**No marker for an upload that replaces a stored file (Inference hooks)**

Distinguishing a first upload from one that replaces an existing file can't be done from the request that an AI security server receives under Inference hooks file checks (beta, Claude Enterprise). The request, called a file frame, has nothing that separates the two cases. On a replacement, its details come from two files: type, size, labels, and content refer to the incoming one, while the name is that of the one already stored. That name is delivered in `file_name`.